**How far apart should cache breakpoints be when one turn has dozens of blocks?**

About 15 positions apart. In Claude API prompt caching, a `cache_control` breakpoint reaches back at most 20 positions to find an earlier cache entry, and beyond that distance the request misses silently. Two fixes work for long turns, such as sequential tool loops or turns with many text and image blocks:

1. Add an intermediate breakpoint roughly every 15 positions.
2. Set the marker on a block no more than 20 positions after the last block cached in the previous turn.

The marker itself is the usual one:

```json
"cache_control": {"type": "ephemeral"}
```

When counting, treat a run of consecutive `tool_use` blocks as one position, and likewise a run of consecutive `tool_result` blocks.